"Our group is small, so let's just write in our founding document that this rule doesn't apply to us." Dmitri, who helps organize a Model Context Protocol (MCP) community group, proposed this to skip a leadership requirement he found inconvenient.

That route is closed under SEP-2149, the MCP governance proposal created on 2025-01-15 and now Final. Its Group Governance rules apply to every MCP Working Group (a group producing proposals and code) and every Interest Group (a group for discussion and requirements gathering), and an individual group's charter cannot override them. Where a rule differs between the two group types, SEP-2149 says so explicitly. Dmitri can check whether such a difference is noted for his group type; otherwise the rule stands. SEP-2149 is a historical record, with the current MCP specification and changelog being authoritative.